A maintenance planner scans long lists of work order numbers and downtime minutes. He asks how such lists are meant to look on pages from Claude for Manufacturing, since he expected spreadsheet-style gridlines.

The plugin's artifact style guide specifies hairline row dividers and no heavy grid. Numbers and identifiers are right-aligned in `--font-mono`, the monospace font token. The guide treats part numbers and work order numbers as identifiers rather than prose, set in mono so that `PN-4471-B` and `PN-4471-8` are distinguishable at a glance.

Each table is wrapped in `.table-scroll`, as in the guide's markup:

```html
<div class="table-scroll">
  <table>
    <thead><tr><th>Source</th><th>Last refreshed</th><th>Covers</th><th>Status</th></tr></thead>
  </table>
</div>
```

Wide tables get their own `overflow-x: auto` wrapper so the page never scrolls sideways.